Giving an agent in Claude Managed Agents (beta) something to consult in the middle of a turn is a different setting from giving it a roster of agents to delegate to. With the `multiagent_20261001` type, the roster in `subagents.predefined_agents` is for delegation targets, and putting an advisor there is the wrong placement. The advisor has a dedicated place one level up, directly inside the `multiagent` block: the member named `advisor`. Amazon Bedrock offers neither this type nor advisor models.